**Which `stop_reason` values mean "go around again" in a manual Claude API tool loop, and do I execute tools for all of them?**

Continue on `tool_use` and `pause_turn`, plus `compaction` if you set `pause_after_compaction`. Execute your tools only on `tool_use`. A `pause_turn` means the server-side tool loop hit its iteration limit, so you append the response unchanged and send the request again, with a cap on resumes.

```python
while response.stop_reason in ("tool_use", "pause_turn"):  # add "compaction" if needed; cap resumes
    messages.append({"role": "assistant", "content": response.content})
    if response.stop_reason == "tool_use":
        messages.append({"role": "user", "content": run_tools(response)})  # your tool_result blocks
    response = client.messages.create(
        model="claude-opus-5-6", max_tokens=16000, messages=messages, tools=tools
    )
```

Async tools differ: their loop also continues past `end_turn` while a call is running.